**Which version and beta values accompany a memory store lookup on Amazon Bedrock**

To state a version and a beta when reading a Managed Agents memory store (a named container holding agent memories) on Amazon Bedrock, Anthropic's curl example for the beta Retrieve a Memory Store endpoint adds two optional headers. The value `2026-10-21` travels in `anthropic-version`. The value `managed-agents-2026-04-01` travels in `anthropic-beta`. The dates in the two values differ, so each belongs with its own header.

```bash
-H 'anthropic-version: 2026-10-21' \
-H 'anthropic-beta: managed-agents-2026-04-01'
```